A prompt argument in MCP cannot be mapped to a custom HTTP header under the design accepted in SEP-2243, created 2026-02-04. Arguments for `prompts/get` are a plain `{name, description, required}` array with no JSON Schema in which to put an annotation. Resources lack an equivalent schema too, though the single `uri` of `resources/read` already reaches intermediaries through the `Mcp-Name` header on Streamable HTTP. The annotation in question, `x-mcp-header`, would need `inputSchema`-style definitions on resources and prompts, which was recorded as a possible future extension. Later protocol changes are tracked in the current MCP specification.